The `page` query parameter of List Dreams (`GET /v1/dreams`, a beta endpoint of the Claude API) is an optional string cursor that selects which page of results to return. Omitting it yields the first page. For each later page, the caller copies the `next_page` value from the preceding response into `page`. A `next_page` of `null` marks the final page.

```
GET /v1/dreams
GET /v1/dreams?page=<next_page from the previous response>
```